**Claude Enterprise Analytics API field renames in version `2026-10-21`**

The Claude Enterprise Analytics API drops the old names of two renamed response fields in Claude API version `2026-10-21`. In per-user usage reports and per-user cost reports, `actor.email_address` replaces `actor.email`. In activity summaries, `data` replaces `summaries`. Responses no longer include the old names, so code written against `2023-06-01` that reads either one has to switch to the new name as part of the upgrade.